**New to tool use here. If Claude saves something to memory under zero data retention, who decides when it gets deleted?**

You do. For zero data retention (ZDR), the Claude memory tool's data handling is client-side memory storage where the developer controls data retention. "Client-side" means that Claude only asks for file operations, such as creating or deleting a file under `/memories`, and your application performs them on storage you run. The lifetime of those files follows the rules you set. One recommended practice is to periodically delete memory files that haven't been accessed in a long time. Keep the exception in mind as well: the tool is ZDR eligible, but restrictions apply to Covered Models.